Three customers of a small outdoor-gear store were promised delivery by Tuesday, and on Thursday their orders still have not shipped. The operations manager learned of it from an angry email and wants her business summary to catch late orders first.

The business-pulse skill in Anthropic's Small Business plugin pulls fulfillment status from Shopify into the Watch List section of its report, the pulse. It calls orders left unfulfilled past SLA, meaning past the service window promised to the customer, the most actionable thing in the pulse. It says unfulfilled orders past their promised window belong near the top.

The skill gives three reasons. These orders are time-sensitive, they turn into complaints, and no other section of the pulse surfaces them. With Shopify connected, the manager should find the overdue orders near the top of what she reads.